A busy head of finance dreads receiving pages of raw analysis about her organization's wallets and tokens. Step 3 of the tres-erp-rule-suggestions skill in the TRES Finance plugin tells Claude to read all files in `data/<org_name>/` and build understanding internally: "do NOT dump a wall of text." Its checklist, not meant to be presented verbatim, has six items. Verified asset classes come from `transaction_profile.txt` with exact names, never invented or guessed. Tags, the activity labels on transactions, are grouped by purpose, such as clearing, DeFi, expenses or noise. Available accounts from `chart_of_accounts.txt` are grouped by type with UUIDs noted. Rules in `existing_rules.txt` are checked for coverage, gaps and naming convention. Wallets in `wallets.txt` are grouped by purpose, and `transaction_profile.txt` shows which wallet holds which verified assets.